A game studio writes character dialogue with Claude through its Google Cloud project. A new developer installs Anthropic's command-line tool and asks which browser sign-in or secret key to request.

For Claude Models on Google Cloud (Anthropic managed), the answer is neither. The `ant` CLI authenticates with Google Application Default Credentials there, in place of `ant auth login` or an API key. After setting up those credentials, the developer supplies two identifiers: the project ID and the workspace ID.

They can be flags, `--google-cloud-project` and `--google-cloud-workspace-id`, or environment variables:

```bash
export ANTHROPIC_GOOGLE_CLOUD_PROJECT=your-project-id
export ANTHROPIC_GOOGLE_CLOUD_WORKSPACE_ID=your-workspace-id
ant auth status
```

Both values above are placeholders. The last command confirms the setup: the row labelled `Google Cloud` should be marked `(active)`, meaning the CLI selected these settings as its credential source.